Priya leads a small backend team on a Claude Team plan. Her developers start Claude Code tasks from claude.ai, but the code depends on services that exist only inside the company network, and she wants those tasks to run on her own servers.

A Claude Code self-hosted environment fits, because it executes cloud sessions (sessions that run somewhere other than the developer's machine) on infrastructure her organization operates. The feature is in public beta on Team and Enterprise plans and is off by default.

The basic setup has four steps:

1. Install Claude Code.
2. Create an environment, a named destination for sessions, in claude.ai admin settings.
3. Start a runner, the program on her host that executes sessions.
4. Route a first session to it by choosing the environment in the picker shown at session start.

A runner then claims the session, clones the chosen repository, and starts Claude Code.